**`max_tokens` versus `task_budget`: no ordering rule**

`max_tokens` is a hard cap on the tokens generated in a single Claude Messages API request. `task_budget` (beta, `task-budgets-2026-03-13` header, supported models such as Claude Opus 5.6) is an advisory cap over a full agentic loop that may span many requests. Their scopes differ, so neither must be at or below the other. Here the per-request cap is twice the loop budget, which is valid:

```json
{
  "max_tokens": 128000,
  "output_config": {
    "task_budget": {"type": "tokens", "total": 64000}
  }
}
```

A loop budget larger than `max_tokens` is equally acceptable.